**How to grant and confirm Microsoft Entra admin consent for Claude for Intune**

Claude for Intune, the managed version of Claude for iOS available on the Enterprise plan, needs admin consent in your Microsoft Entra tenant before employees can sign in. Every organization must do this. The consent approves the permission the app uses to work with Microsoft Intune app protection, and it registers the app in your tenant so that you can select it in a Conditional Access policy. An Entra admin has to grant it; employees who sign in with "Continue with Microsoft" do not.

1. As a tenant admin, open this URL, replacing {organization} with your tenant ID or domain:

```
https://login.microsoftonline.com/{organization}/adminconsent?client_id=bb747f0e-002b-4882-9960-916fe00a2b90
```

2. Select "Accept". The browser may show a blank page afterward, which is expected.
3. In the Microsoft Entra admin center, go to Enterprise applications and open "Claude for Intune (Public)".
4. Select Permissions and look at the "Admin consent" tab. "Microsoft Mobile Application Management" should be listed there.
5. If that entry is missing, select "Grant admin consent" on the same page.

**Requiring app protection at sign-in**

If you want Conditional Access to require app protection when employees sign in to Claude for Intune, target the rule at "All resources" with Grant = Require app protection policy. A rule that names only Office 365 or Claude SSO does not cover Claude for Intune. Microsoft Authenticator must be installed on the device.